**Using a gcloud access token to look up a Message Batch**

The command `gcloud auth application-default print-access-token` outputs an access token, and the curl request below inserts that output after `Bearer` in the `Authorization` header:

```bash
curl https://claude.googleapis.com/v1/projects/$ANTHROPIC_GOOGLE_CLOUD_PROJECT/locations/global/workspaces/$ANTHROPIC_GOOGLE_CLOUD_WORKSPACE_ID/invoke/v1/messages/batches/$MESSAGE_BATCH_ID \
    -H 'anthropic-version: 2026-10-21' \
    -H "Authorization: Bearer $(gcloud auth application-default print-access-token)"
```

Three shell variables fill the path with the project, the workspace ID and the batch ID. This request is how the Claude API's Retrieve a Message Batch endpoint is reached on Google Cloud (Anthropic managed).